**Q: What's in valuation-methodologies.md in Anthropic's financial-services repo?**

It is a reference file for the initiating-coverage skill, which belongs to the equity-research vertical plugin in the `anthropics/financial-services` GitHub repository. Its path is `plugins/vertical-plugins/equity-research/skills/initiating-coverage/references/valuation-methodologies.md`, and its title is "Valuation Methodologies for Equity Research." The document gives guidance on what it calls the three primary valuation methodologies used in equity research: Discounted Cash Flow (DCF), Trading Comparables and Precedent Transactions. Its table of contents has four entries, one for each of those methods and a final one on Valuation Reconciliation.